**Code review: a strict-tool client for the Claude Messages API (Python SDK)**

The submitted function serves an application that uses strict tool use, a feature under which tool calls are meant to match a declared schema. `run_tools` and `first_text` are the author's own helpers.

```python
def process(response):
    match response.stop_reason:
        case "tool_use":
            return run_tools(response)
        case _:
            return first_text(response)
```

**Too few branches.** Checking `stop_reason`, the field that says why generation ended, is the right habit, but only one value is named. Please add separate cases for `"max_tokens"`, `"model_context_window_exceeded"`, `"pause_turn"` and `"refusal"`. The wildcard can stay for `end_turn`, returning the first text block.

**Schema failures slip through.** Because `case _` regards every other value as complete, a response stopped with `schema_enforcement_failed` would be handed to the caller as a normal answer. Models later than Claude 5.5 can return that value in the uncommon event that structured output or a strict tool call departs from the schema. It needs its own case that discards the response and leaves its tool calls unexecuted.

**No handling for failed requests.** `process` sees only responses that succeeded. The caller should guard the request itself and branch on the HTTP status:

```python
try:
    response = client.messages.create(
        model="claude-opus-5-6",
        max_tokens=1024,
        messages=messages,
        tools=tools,
    )
    result = process(response)
except anthropic.APIStatusError as e:
    match e.status_code:
        case 429:
            print("Rate limit exceeded")
        case 500:
            print("Server error")
```

With this layout, stop reasons are examined inside the `try` block once a response exists, while a rate limit (429) or server error (500) lands in the `except` block.